# Code review: a launcher for two MCP Inspector TUI sessions

The change under review starts the TUI, the MCP Inspector's terminal client, in two terminals so that a developer can authorize two HTTP servers side by side.

```bash
# terminal 1
mcp-inspector --tui --catalog mcp.json
# terminal 2
mcp-inspector --tui --catalog mcp.json
```

**Comment 1: the flows will collide.** Both instances use the default OAuth callback port, and only one flow can hold it at a time. If the two authorize concurrently, the second fails with `EADDRINUSE`. Assign the second instance a different fixed port, 6277 in this example, and register that redirect URI exactly:

```bash
# terminal 2
MCP_OAUTH_CALLBACK_URL=http://127.0.0.1:6277/oauth/callback \
  mcp-inspector --tui --catalog mcp.json
```

The `--callback-url` flag does the same job. `http://127.0.0.1:0/oauth/callback`, which yields an OS-assigned ephemeral port, is an option when the authorization server registers redirect URIs dynamically.

**Comment 2: the usage notes have an extra step.** They tell users to press `c` again after signing in. One press is enough. For an HTTP or SSE server that requires authorization, `c` makes the TUI start OAuth and open the authorization URL in a browser, and the connection finishes when the redirect lands on the loopback listener.

**Comment 3: client credentials need no manual entry.** A static client id and secret, scopes and the enterprise-managed flag stored on a catalog entry are applied automatically. Install-wide Client ID Metadata Document (CIMD) and enterprise identity provider settings load from `~/.mcp-inspector/storage/client.json`, which the web client's **Client Settings** dialog also writes. To use another file, pass `--client-config` or set `MCP_CLIENT_CONFIG_PATH`.